Redesigned Claude projects launched on September 17, 2026 as a beta with limited access. They became available to select Claude Pro and Max subscribers who met two conditions: they use cloud sessions in Claude Code, and they have no existing projects on the web or desktop. Anthropic told subscribers on Pro or Max who did not have access yet that they could join a waitlist.